**Chris Whyde on Claude-built travel itineraries**

Chris Whyde, a Senior VP of Engineering and Data Science, is quoted among the Claude on Amazon Bedrock customers on Anthropic's "Claude on AWS" page. He said Claude extracted geospatial data from his company's vast content libraries and rapidly built personalized travel itineraries, work that would otherwise take his team days to do manually. According to Whyde, this had already reduced production costs by 80% in tested markets.